**Avoiding server state while an MCP tool waits for its first input**

Holding state for a request that cannot start yet is avoidable. An MCP tool that needs answers from the client up front can ask for them statelessly and postpone creating a task until those answers are in hand. At that point the task gives it the persistent processing it needs. This pattern is the ephemeral-to-persistent switch in Model Context Protocol SEP-2322, Multi Round-Trip Requests (created 2026-02-03), where "ephemeral" means no server-side state and "persistent" means Tasks-based. The SEP is Final and kept as a record of the accepted design.